`storage.status.type` holds a bucket's status once the Python SDK has fetched its External Storage, which is Anthropic's record of a customer-owned bucket for Enterprise Frontier Safeguards (EFS, in beta).

```python
client = anthropic.Anthropic()

storage = client.beta.organization.external_storage.retrieve(
    "estrg_01SDCCSbTxrXDpWc1phhtcfK"
)

print(f"status: {storage.status.type}")
```

When the status is `available` or `active`, `status.healthy` gives the outcome of the latest check. The Claude Console displays `false` as **Failed last check**. A `true` value can persist after the bucket has stopped working.